**Q: Can I just paste our collector's API token into the OTLP headers setting for Claude Desktop?**

No. In Claude Desktop on 3P (a third-party deployment of the app), the `otlpHeaders` managed-configuration key, shown in the app as "OTLP headers", holds static headers for routing and tenants only, and credentials do not belong in it. The key is an object of name → value pairs, available since version 1.2581.0, that applies to telemetry sent to your OpenTelemetry (OTLP) collector.

Two other keys handle authentication. `otlpAuthMode` ("Collector authentication") can send a user's bearer-token inference credential, which suits only a collector that you operate. `otlpHeadersHelper` ("OTLP headers helper script") points to a script that prints collector headers as JSON.